**Who do I ask about my Claude for Education account?**

*Got a question about my university Claude account. Who handles that?*

Start with your university's administrator or administrators. Anthropic encourages users with any questions about a Claude for Education plan account to contact them. Much of what shapes the account is decided on the university's side: its designated Primary Owner manages the account and all associated data, the organization determines which Claude services and features you can access, and it may have internal usage policies. Your Claude for Education administrator is also the person to ask for details of the agreement between Anthropic and your university, which governs your use of the account.